`confirm_routing` and `closing_action` are two settings in the practice profile, the team file written by the cold-start interview of Anthropic's commercial-legal plugin. The first appears under Review preferences:

```
confirm_routing: true   # Set to false to skip routing confirmation and proceed automatically
```

Routing here means which skills will run on a contract and which exhibits attach to which skill. The second, under NDA triage preferences, holds the instruction that the user wants appended to every NDA triage output.